Three tools are listed for working with Expensify data from Claude. One is called `Search`, and the other two have names that begin with "Get": `GetCurrentUser` and `GetWorkspaceList`. All three belong to the Expensify MCP server, the connector in the Claude marketplace that links Claude directly to a person's Expensify account.